Nicole Hedley, co-founder of the software development company Headstart, envisions a future in which AI handles implementation details. In Anthropic's case study on Headstart she says, "I have this picture of the AI coding and people doing the fun stuff like having conversations, solving problems, and whiteboarding." She believes the development paradigm will shift and that traditional coding environments could disappear.